**Q: My manager wants three things about our Claude spend: who's responsible for it, which keys burn the most, and a chart over time. Do I need three different tools?**

One covers all of it: the Usage and Cost Analytics API, currently in beta.

For attribution, it breaks cost and token usage down by workspace, API key, model, service tier, or the identity that made each request. For the biggest consumers, it ranks results by tokens, requests, or cost, which answers a question like "which API keys spend the most this month?" For the chart, it splits results into time buckets of a day, an hour, or a minute, giving you a time series that can feed a dashboard or a finance report.